A systems integrator wants the quality overview to show an owner and a due date for each open problem, and considers adding those columns directly to the format of the nonconformance write-up. The claude-for-manufacturing plugin took a different route.

Its nonconformance report (NCR) has its own contract, `ncr.md`, which is the handoff between two skills: `ncr-writeup` emits it and `root-cause-capa` consumes it. The register's row is defined separately, in the quality register record contract, so that `ncr.md` stays stable. The row copies the few NCR fields the register displays, such as `ncr_ref`, `site` and `part_number`, and adds the fields that only a register needs. Register-specific information belongs in the row, and the handoff between the two skills is left alone.